**I've always assumed agentic coding mostly helps people who are already experts in the area they're working on. Is that how Anthropic sees it?**

No. Anthropic's article on the benefits of agentic coding argues close to the opposite, listing "democratized access to complex development capabilities" as one of the benefits. Agentic coding means AI agents executing entire development tasks rather than only suggesting snippets, and the article says this makes sophisticated development accessible whatever your specialization happens to be. Tasks that call for deep expertise become achievable, in Anthropic's account, when you work with Claude as your thinking partner. The article adds that this democratization has immediate practical impact.